Calendar events created with Claude for iOS sometimes fail to open correctly, and three checks cover this problem. The first is to verify that a calendar app is installed on the device. The second is to confirm that the preferred calendar app is set as the default for calendar events. The third is to make sure the calendar app being used is up to date.